**Can my Cloud Functions code prove its identity to the Claude API, or is that only for VMs?**

It can, and it isn't limited to VMs. Workload Identity Federation (WIF) lets a workload trade an identity token from its cloud provider for Claude API access. On Google Cloud, the test is whether the compute environment can reach the instance metadata server. If it can, it can ask for a Google-signed identity token representing the service account attached to it. Cloud Functions qualifies, as do Cloud Run, App Engine, Compute Engine (GCE), and Google Kubernetes Engine (GKE) with Workload Identity. Note the condition on that last one: for Google-signed tokens on GKE, Workload Identity has to be enabled on the cluster.